**Type safety in the anthropic-sdk-ruby contributor guide**

CLAUDE.md, the contributor guide in the anthropic-sdk-ruby repository (the official Ruby SDK for the Claude API), opens its style notes by putting type safety first. It names three moves that are occasionally necessary but usually signal that code should be restructured: downgrading a Sorbet `# typed:` sigil, widening a signature to `T.anything` or `untyped`, and comparing enum values as bare strings. The preferred alternatives are to narrow by class, to keep `@param`/`@return` tags and rbi/rbs types precise, and to let the SDK's converters handle coercion.